**Q: People on my team change models mid-session in Claude Code without thinking about it. Can I step in before the change takes effect?**

Use the PreModelSwitch hook event. Claude Code runs it before applying a model switch that the user or a client requested, so your handler acts while the session is still on the current model. It serves three purposes: blocking a switch, requiring confirmation, or showing what the switch will cost before it happens.

PreModelSwitch requires Claude Code v2.1.251 or later, so check your team's versions first. It also covers requested switches only. Changes that Claude Code makes by itself, such as an automatic model fallback, don't pass through this event.